**Is cloud metadata access harmless in a Linked billing sandbox?**

*Our pods mount an identity token and can reach the cloud metadata server. The agent only has one customer's access token, so does that matter?*

It matters. A sandbox running an agent for a Linked billing customer (Claude Platform OAuth beta) should have neither a mounted identity token nor a route to a cloud metadata server.

Either one could let sandboxed code obtain a JWT. If that JWT matches your app's client authentication (how your app proves its identity, using a JWT from your identity provider) or one of your federation rules, the code could authenticate as your app or as one of your service accounts. Remove the mount and block the metadata server for these sandboxes.